**The Shell commands tool and command allowlists**

The built-in **Shell commands** tool in Claude for Government, like **Web search** and **Web fetch**, can be turned on, turned off, or set to require approval, but administrators cannot allowlist individual commands enterprise-wide in Chat or Cowork. For Code sessions in Claude Desktop, the **Claude Code** section of the Config page has no list of allowed commands. Permission rules in a Claude Code managed-settings file on the device can allow individual commands, but they apply in Code sessions only where the organization's Claude Code settings don't reach them.